**The only person who knew the key has left**

A furniture maker's sole administrator resigned, and nobody can find the credential for the company's self-hosted Claude Managed Agents server, which runs a cut-list planning agent. The new developer drafts a message asking Anthropic to look up the key, or to connect and read the log.

Anthropic can do neither. It has no remote access to a self-hosted server or to its log. It also issues none of the credentials that the server accepts and holds none of them.

Every accepted credential has one of three origins: the company set or created it, the company's identity provider issued it, or the server generated it, like the token it hands a worker with each piece of work. The developer therefore has to look within the company's own systems. The log is there too, since the server writes it to standard error.